**Q: If Claude writes the moderation rules, won't a hallucinated field end up deciding what gets blocked? I assumed the Claude Cookbook pipeline simply trusts the first output.**

It doesn't. In "Content policy enforcement with Claude," the Python function `pipeline.compile_policies` runs a repair loop. After Claude returns a compiled ruleset, `validate_document` checks it statically against the extraction schema (the typed content fields) and the context schema (placement facts such as `state`). If the checker finds problems, for example an invented field, they go back to Claude as a fix-only turn that begins "Fix ONLY these problems:". The new reply is validated again, up to `max_repair_rounds` repairs. The loop's success path returns the document once the problem list is empty, so such hallucinations are caught by the validator instead of reaching the rule engine that issues verdicts.